Access token reuse in Claude Tag federated agent access applies when an authorization server returns an `expires_in` between 5 minutes and 1 day. Such a token is reused until about five minutes before it expires. For tokens shorter than 10 minutes, reuse instead lasts until half the lifetime has passed. A one-hour token, for example, serves requests for about 55 minutes. This is current behavior and may change.